**Whether a user or project can add models to a managed allowlist in Claude Code**

A developer who adds a model to user, project or local settings does not widen an admin's list. As long as the applied managed settings contain `availableModels`, Claude Code uses only that managed list, with one exception: a host platform can replace it. Versions earlier than v2.1.175 did fold lower-precedence entries into the managed list. If managed settings define no such list, the user, project and local lists are joined end to end and duplicates are removed.